The CFO of a manufacturing firm opens the monthly package and sees commentary on cash, even though cash barely moved. She had expected quiet lines to be skipped and asks whether something went wrong.

Nothing did. The variance-commentary skill, found in the month-end-closer plugin of Anthropic's anthropics/financial-services repository, keeps an "always comment" list with three items: revenue, headcount cost and cash. The skill tells Claude to flag a line if either its absolute variance reaches the firm's materiality threshold or it appears on this list. Since either condition suffices, these three lines are flagged even when their variance falls below the threshold.

For her package, this means revenue, headcount cost and cash receive commentary each period whatever their size of movement. Other lines appear only when their variance is at or above the threshold.